**Giving an executor an advisor in Managed Agents versus the Messages API**

How a Claude executor model gains access to a stronger advisor model depends on the product. For an agent in Managed Agents, the setting is `advisor`, placed inside the agent's `multiagent` block. That route offers neither a `max_uses` option nor a `max_tokens` option. For a Messages API call, the advisor is declared as a tool: the request's `tools` array gets an entry whose type is `advisor_20260301`. The advisor tool is in beta, under the header `advisor-tool-2026-03-01`.